Reading one value off a graph, finding the change between two years, and dividing one plotted metric by another are all questions that can be handed to Claude along with the chart itself. Asked for Carvana's 2016 revenue per retail unit sold, Claude took $365 million and 18,761 units from two charts and answered about $19,455. That example appears in a Claude Cookbook recipe dated March 3, 2024, which uses the model `claude-sonnet-5-5` on the Claude API and extends the same ability to whole slide decks. Calculated answers of this kind occasionally contain arithmetic slips, so the recipe suggests giving Claude a calculator tool.